Farid has just joined a mobile team as a developer and inherited an app he has never seen. He wants to learn which tickets exist, what requirements the project has and how the app was scanned before. His company tracks this in the Conviso Platform.

The Conviso MCP Server is a plugin in the Claude marketplace that exposes that platform to MCP clients, the applications that call an MCP server's tools. Its listed tools for tickets, requirements, applications and scans include:

```
get_tickets
get_ticket
get_requirements
get_requirement
get_project_requirements
get_applications
get_application
get_scan_histories
```

Tickets, requirements and applications each have a plural and a singular tool. Requirements have a third, `get_project_requirements`, which matches Farid's question about the project. Scans are covered by `get_scan_histories`, the name that fits his question about earlier scanning.